**Q: My sign-in code works on our test server. How do I see the real dialog that Claude users get when they add my connector?**

Use the **Test sign-in** button in the Claude Console. To test signing in with Claude (beta) on your connector:

1. Deploy your changes to the authorization server that your listing uses.
2. In the Claude Console, open your app from **OAuth apps**.
3. On the app's **Settings** tab, find your connector under **Connectors**.
4. Click **Test sign-in** to test with the **How do you want to sign in?** dialog box.

While the OAuth app is in testing, show the Claude button on your login page only to your test users, since they are the only people who can sign in through the app at that stage.